An operations lead supports researchers, bankers, corporate development staff and salespeople. He wants to know which saved data files he will find no matter who ordered the company one-pager.

The S&P Global plugin's tear-sheet skill, in the anthropics/financial-services repository, uses three intermediate files for all four audience types (Equity Research, IB/M&A, Corp Dev and Sales/BD):

- `/tmp/tear-sheet/company-profile.txt` is key-value text with fields such as name, ticker, exchange, HQ, sector, market_cap, enterprise_value, stock_price, 52wk_high, 52wk_low, shares_outstanding, beta and ownership.
- `/tmp/tear-sheet/financials.csv` has the columns `period,line_item,value,source`.
- `/tmp/tear-sheet/calculations.csv` has the columns `metric,value,formula,components` and is written in Step 3b, Calculate Derived Metrics.

An example row of the last file:

```
net_debt_fy2024,2150,total_debt-cash,"4200-2050"
```

These files, together with the audience-specific ones, are the single source of truth for the document's numbers.